Data event logging is the AWS CloudTrail option that records reads, writes, and deletes of objects in an Amazon S3 bucket. It matters for customer-owned storage with Enterprise Frontier Safeguards (EFS), in beta, because CloudTrail Event history doesn't show these object operations when Anthropic performs them. They are Amazon S3 data events, and Event history leaves them out. Turn on data event logging for your bucket to have CloudTrail capture them. AWS charges for this logging.